`advisor_tool_result_error` is the content type that the Claude API's advisor tool (beta) returns when an advisor call fails. The advisor tool lets an executor model consult a stronger advisor model mid-generation, and a failure arrives inside the `advisor_tool_result` block:

```json
{
  "type": "advisor_tool_result",
  "tool_use_id": "srvtoolu_abc123",
  "content": {
    "type": "advisor_tool_result_error",
    "error_code": "overloaded"
  }
}
```

The `error_code` field gives the reason. The executor receives this error and carries on with the task without further advice, and the Messages API request as a whole does not fail.